**When to announce the new plan to staff**

Daniel leads internal communications at an architecture firm that is moving from Claude Team to a sales-assisted Enterprise plan, the kind arranged through the Anthropic sales team. He has drafted an email telling everyone to try the new features at 9 a.m. on the contract's first day.

That timing is risky. Once the agreement is countersigned, the organization is provisioned on its contracted start date, but activation may not complete until later that day. The internal rollout is better planned for the next business morning, which avoids disruption in the middle of a workday.

One step comes earlier still: the firm should agree on a go-live time with its Anthropic account executive before the contract is countersigned. Daniel can then schedule his email for the business morning after the start date.